Mireille is writing a desktop tutoring app in C++ and wants live video lessons inside it. Before she can join a call, she needs the one object that everything else hangs from, and she needs a way to dispose of it when the program closes.

The Zoom Video SDK for Windows provides a pair of factory functions for this, listed in the Windows API reference that ships with the Zoom plugin in anthropics/knowledge-work-plugins:

```cpp
IZoomVideoSDK* CreateZoomVideoSDKObj();
void DestroyZoomVideoSDKObj();
```

`CreateZoomVideoSDKObj()` takes no arguments and hands back a pointer to `IZoomVideoSDK`, the main interface and singleton entry point from which sessions and helpers are reached. `DestroyZoomVideoSDKObj()` destroys the SDK object. It also takes no arguments, so Mireille does not pass her pointer back in, and it returns nothing.